On a Thursday afternoon, a project manager receives a polished Phase 2 protocol that a colleague drafted with Claude. It follows the company template, and he is tempted to mark the task complete and move the timeline forward.

The document is not ready for that. A clinical trial protocol drafted by Claude is not medical, legal or regulatory advice, and the team's own experts need to review it. He routes it for three kinds of review: clinical, regulatory and legal. Separately, he asks a biostatistician to confirm the sample size.

These steps apply even though his colleague already confirmed the endpoint and sample size assumptions before Claude wrote the draft. To help the regulatory reviewer, the team can ask Claude to link and quote the FDA guidance it used so that the originals can be checked.